Retired is the lifecycle state in which a Claude model is no longer available for use, and from that point requests to it fail. On the Claude API specifically, the Messages API answers a request for a retired model with a 404 `not_found_error`. A request naming `claude-opus-4-1-20250805`, which was retired on August 5, 2026, is one example that gets this error.